**Q: Provisioning commands and prerequisites for the road trip planner quickstart?**

Two commands provision the road trip planner from Anthropic's claude-quickstarts repository, run in this order:

```bash
npm install
./agents/setup.sh
```

The setup script calls `ant apply` for you and passes it `--yes`. That command creates the Claude Managed Agents resources the app depends on. Two tools must be installed first: the `ant` CLI at version 2.0 or later, and `jq`. In the quickstart's setup walkthrough, provisioning comes after you have put the National Park Service and Windy keys in `.env` and verified them with curl, and before you start the app with `npm run dev`.